`archive` and `delete` are two different operations on a Managed Agents environment, the object that sessions reference through `environmentID`. Archiving makes the environment read-only, and existing sessions continue. Deleting is possible only if no sessions reference the environment. In the Claude PHP SDK, each method is found on `$client->beta->environments` in the beta namespace and takes the environment ID.

```php
// Read-only, existing sessions continue
$client->beta->environments->archive($environment->id);

// Only if no sessions reference it
$client->beta->environments->delete($environment->id);
```